**Hooks in frontmatter and plugins: Claude Code 2.1.0**

Claude Code 2.1.0 extended where hooks can be defined. Agent frontmatter gained hooks support, so an agent can define PreToolUse, PostToolUse and Stop hooks scoped to its lifecycle. Skill and slash command frontmatter gained hooks support too. The release added a hook config option:

```yaml
once: true
```

Plugins also gained the prompt and agent hook types; previously only command hooks were supported from plugins.